**Q: How do I get a complete write-up from Claude Opus 5.6 without inviting padding?**

Add this text to the system prompt when detailed work, such as a legal review, leaves things out:

```text
Do not set yourself a word, page or item target. Keep each point tight, but never shorten the work by leaving points out: the reader uses it as the full record and will not re-read the sources, so anything omitted is lost to them. Keep any summary short and let the body run as long as the material needs.
```

Each point stays tight and the summary stays short, but every point is kept and the body has no self-imposed cap. The text also gives Claude Opus 5.6 a reason: the reader relies on the output as the whole record and won't return to the sources.

It isn't meant as a default. In Anthropic's testing, legal and research responses grew 25–35 percent longer and cost 15–25 percent more.